**Running without a paging tool**

Ravi is one of four engineers at a startup that has no paging service. He wants to know what happens during a serious overnight failure if that piece is simply missing from the setup.

Anthropic's On-Call Kit (anthropics/oncall-kit) has a place for this. Its `STACK.md` template, which binds capabilities such as `pager` to tool connections, includes a Gaps section. That section lists anything unbound and what degrades without it. The template's example matches Ravi's case: with no `pager` connected, the paging routine is skipped, and page-severity incidents fall back to @-mentioning the escalation contact per `ONCALL.md`. The placeholder reads:

```
- {{e.g. no `pager` connected → paging routine skipped; page-severity
  incidents fall back to @-mentioning {{@escalation}} per ONCALL.md}}
```

Ravi should read the Gaps section of his generated file to see which behavior is reduced.